A clue planted in chapter one of a mystery novel must pay off in chapter twenty. The developer of a co-writing tool wants smaller requests but fears that sending only the author's latest note will make Claude lose the clue.

Message threads, a beta feature of the Messages API, shrink the upload and leave the model's input whole. After a first request with `"thread": {"type": "create"}`, later requests carry new messages plus `"thread": {"type": "continue", "previous_message_id": "<previous id>"}`. The API rebuilds the conversation on the server before it calls the model, so Claude receives every earlier turn, chapter one included. The response is the usual Messages API message, so the tool's code for reading `content` blocks stays as it is. Each request needs the `message-threads-2026-08-12` beta header, and the tool keeps its own transcript in case the thread expires.